**How to Start a Nonprofit Impact Report in Claude**

Claude Academy estimates about 15 minutes for this task, in which Claude turns program data and participant outcomes into a narrative report with data visualizations, stakeholder-specific insights and success stories.

**Step 1: Collect your program metrics.** Claude needs uploaded spreadsheets (XLSX files, for example), databases or documents. A typical set covers:

- participant enrollment and demographics
- attendance or engagement tracking
- pre/post assessment scores or skill development measures
- volunteer or staff hours
- program satisfaction surveys
- financial data: revenue sources, expenses and cost per participant
- qualitative feedback from participants or families

**Step 2: Upload the raw files.** Send the actual source data instead of a report you have already summarized. Messy spreadsheets, incomplete datasets and varied formats are all workable for Claude. If your outcomes sheet has 500 rows, upload all 500, because the complete dataset lets Claude calculate metrics, spot trends and find patterns that a sample would hide.

**Step 3: Write the request.** Cover these five things:

- *Who you are:* your role and organization, such as Program Director at a nonprofit offering after-school tutoring.
- *Who reads it:* for instance the board, major donors and foundation funders.
- *What you uploaded:* name each dataset.
- *Which sections you need:* an executive summary, data visualizations, narrative sections, demographics and community impact, a financial overview, and next year's goals.
- *Design and tone:* for example, sophisticated design that matches professional nonprofit reports, and a voice that is confident about achievements while staying authentic and mission-focused.